Two designers of a Claude-powered board game rules assistant disagree about whether its answers on tie-breaks are really wrong. One keeps screenshots of conversations in a shared folder to back up his case, and nobody can match them to a test run.

The eval they built with `/claude-api build-eval` (inputs, runner, grader) already recorded those conversations under `traces/` in `.claude/hillclimb/<flow>/`. At the end, the workflow offers an option called "Commit the eval and transcripts". It contains everything in the recommended commit, namely the runner, inputs, grader and `.claude/hillclimb/<flow>/`, and adds `traces/`. The option is presented with its actual file count and size.

It pays off only when the transcripts themselves are evidence wanted in the repo, as they are in this dispute. A team that has no such use for them picks the recommended commit, which leaves `traces/` out.